**Q: `Anthropic request failed with ...` in the Rust MCP client. How do I tell why?**

Read the rest of the message. In the Rust client from the Model Context Protocol (MCP) "Build an MCP client" tutorial, the error shows the status first and then the response body, and the body names the cause, such as an invalid key or insufficient credits.

The message comes from `request_model`, the method that posts the conversation history to the Anthropic Messages API at `/v1/messages`. It turns any non-success status into an error that includes the body:

```rust
if !status.is_success() {
    bail!("Anthropic request failed with {status}: {body}");
}
```

If the body reports an invalid key, check the `ANTHROPIC_API_KEY` value in your environment or `.env` file. If it reports insufficient credits, that is what needs fixing.